Elena, a financial analyst, built a reporting skill together with Claude and last saved it in the summer of 2026. A coworker tells her that homemade skills now go through a security check, and she worries her monthly workflow will break.

The check is skill and plugin scanning, available on Claude Enterprise plans, and it does extend to skills created with Claude: each save triggers a scan. There is a date-based exception. Skills made with Claude and saved before November 13, 2026 aren't scanned, and they continue to work. Elena's existing version therefore keeps running. The exception doesn't carry forward, though, because the next version she saves gets scanned. If she updates the skill in December 2026 to add a new chart, that saved version goes through the check.